**The `.env` file for a Zoom App**

The `.env` file holds a Zoom App's configuration in the Zoom plugin's Zoom Apps SDK Debugging Guide. It defines five variables, with the redirect URI set to the ngrok URL plus `/auth`:

```bash
ZOOM_APP_CLIENT_ID=abc123
ZOOM_APP_CLIENT_SECRET=xyz789
ZOOM_APP_REDIRECT_URI=https://xxxxx.ngrok.io/auth
SESSION_SECRET=random-secret-string-here
ZOOM_HOST=https://zoom.us
```

The server loads them with `dotenv`:

```javascript
require('dotenv').config();
```

This file must never be committed, so `.env` and `.env.local` are both added to `.gitignore`.